Switching organization in a second Claude Desktop window can wipe what was being typed in a window whose page is still loading. A first message that was waiting to go out stays unsent in that situation, and a notice tells the person. This handling of text typed during page load came with version v6.28899.2 of Claude Desktop, released on 2026-11-19.